Two areas deserve a question to AWS before a team relies on Anthropic's written description of them: controls and data retention. On Amazon Bedrock, some controls and the retention of data can depart from what Anthropic's guide says for as long as the offering remains in beta. The offering in question is Enterprise Frontier Safeguards (EFS) on Bedrock, and AWS is where a customer asks for the specifics.